Mixpanel, a plugin in the Claude marketplace that provides Mixpanel skills for AI coding agents, works with either of two things: the Mixpanel MCP server or the mixpanel-headless SDK. Its listing names them as alternatives, stating that the plugin "Works with the Mixpanel MCP server or the mixpanel-headless SDK." A user can therefore pair the plugin with the server or with the SDK.